A nonprofit's grant writer works alongside an agent that gathers material from past proposals. He would like to hear its plan before it starts and get a wrap-up when it finishes. The system prompt, inherited from an older batch job, still says "hold all findings for the final response."

With Claude Sonnet 5.5, that line should go first, along with any other instruction that holds updates back. Next, the system prompt should name the points where updates are wanted, for example:

```text
Before your first tool call, write one line on what you are about to do. When you finish, give a short recap.
```

Claude Sonnet 5.5 follows instructions of this kind. Such updates help most in human-in-the-loop work, where a person is supervising the agent, as the grant writer is here.